A code review bot runs on every pull request at a game studio, and some diffs are enormous. To avoid expensive surprises, its author divides the character count by four and skips anything that looks too big. He has no idea how close that guess is.

The Claude API can give him an actual count. In the TypeScript SDK, `client.messages.countTokens` counts a request's input tokens before the request is sent, so he can estimate the input cost in advance and decide whether to proceed.

```typescript
const countResponse = await client.messages.countTokens({
  model: "claude-opus-5-6",
  messages: messages,
  system: system,
});

if (countResponse.input_tokens > reviewTokenLimit) {
  console.log("Diff too large, skipping review");
}
```

`reviewTokenLimit` is a threshold he defines in his own code. When the count is acceptable, the bot calls `client.messages.create` with the same model, messages and system prompt.